**Retrying a 503 `overloaded_error`**

`overloaded_error` with status 503 is retryable in Claude Platform linked billing (beta). Use backoff, and when the response includes a `retry-after` header, wait at least that long. The Claude API returns it after failing to confirm whether it can bill the customer, and the request was neither served nor billed. A request that doesn't bill a customer can get the same error if the API can't read your organization's billing settings.